An MCP (Model Context Protocol) server that offers directory listing for skills cannot cover some folders and skip others. In skill namespaces served as individual files, the root and all subdirectories MUST be listable with `resources/directory/read`. Outside those namespaces the server has a choice, since it MAY answer the method for directory resources under `skill://` or any other scheme. SEP-2640, the Final Skills Extension proposal created 2026-04-23, attaches the mandatory part to servers that declare `directoryRead`.